A DeFi analyst wants to see what a wallet holds in protocols today. The obvious field on the account query looks like the place to ask, but it returns the wallet's whole history. The `tres-asset-balance-validation` skill in the TRES Finance plugin for Claude Code tells Claude not to use that field, the `positions` sub-field on the TRES `internalAccount` query. According to the skill, it returns all historical snapshots, which can be 3000+ entries per wallet, and it will time out or exceed token limits.

The skill uses the dedicated `getStatelessWalletsPositions` query instead, because it returns current positions only. That query takes `walletIdentifiers` and `platform`, and the skill says always to specify `application` as well, since results are empty without it.